Content Area Boundaries is a section in every SKILL.md that the ppt-template-creator skill, from Anthropic's anthropics/financial-services repository, generates for a PowerPoint template. It documents the safe area's left margin, its top (below the subtitle placeholder), its width, and its height (ending before the footer). For 4-quadrant layouts it adds x and width for the left and right columns, and y and height for the top and bottom rows. Custom textboxes, tables and charts must stay inside these limits to avoid overlapping titles, footers and source lines.